A procurement software startup stores its customers' vendor contracts as a pile of files. Users keep asking to filter by counterparty or find every agreement with a particular clause. So far an intern has typed these details into a spreadsheet by hand.

Claude can do this work through automated metadata extraction, which means pulling descriptive facts out of legal documents and categorizing them. The metadata can include the parties involved, dates, contract terms or specific clauses. Once extracted, it organizes the information so that a large document set becomes easier to search, analyze and manage. The startup can have Claude extract those fields from each contract and fill its database with them. This extraction is especially useful for contract management, for compliance checks and for building searchable databases of legal information.